Sign-in keeps failing for a developer building a Model Context Protocol (MCP) client at a wealth management firm. She has questions about how her client registers, which scopes to request and how tokens should be handled, and she is about to put them on the finance group's agenda.

Those questions go to the MCP Authorization IG (Interest Group). Authorization protocol mechanics, meaning OAuth flows, scopes, client registration and token handling, belong there and are out of scope for the Financial Services Interest Group (FSIG). There is shared ground, however: identity and access control for sensitive financial data sit at the boundary between the two groups. Her registration, scope and token questions are plainly Authorization IG matters, whereas a question about identity and access to sensitive financial data would concern both the Authorization IG and FSIG.